**Q: I registered the customer's bucket through the Admin API, so I figured I'd never need the Console. Where do I get the files my customer has to run?**

You still get them from the Claude Console. With Enterprise Frontier Safeguards (EFS, in beta on Claude Platform), registering through `POST /v1/organizations/external_storage` is followed by a trip to the Console for the setup materials.

For Amazon S3, get the setup file and its commands. For Google Cloud Storage, get the Terraform file and the two `terraform` commands, which carry the customer's user profile ID; hand those over together with the Cloud Storage setup steps. In both cases your customer is the one who runs them.